**What happens to a cron deployment when its agent is archived or deleted? I expected an error in the run history and found none.**

You won't find one, since neither case writes a deployment run, the record normally kept for each trigger attempt. In Claude Managed Agents (beta, header `managed-agents-2026-04-01`), both actions end with the scheduled deployment archived, and only the timing differs.

Archiving the agent archives the deployment automatically in the same operation. Deleting the agent takes effect on the deployment later: the next scheduled trigger detects that the agent is missing and archives the deployment at that point.

In both cases no further sessions are created. Archived is a terminal state for a deployment, meaning its schedule has stopped and it can no longer be modified.